**Q: Our Claude Enterprise group already has a spend limit. Isn't that the amount the whole team shares?**

No. A group spend limit applies to each member separately, so every member of the group gets the same monthly limit. It isn't a common pot.

The shared amount you have in mind is a pooled group budget, which is in beta for Claude Enterprise plan organizations. A pooled budget gives the group one monthly amount that all of its members draw from. It doesn't replace the individual limits. It sits on top of each user's own monthly spend limit, so a group with a pooled budget has both a limit for each person and one total for everyone together.